**Field reference: where the Safety Cases API explains a failed or empty read**

A message read is a Safety Cases API request to read a flagged message. When a read doesn't deliver the text, a handful of fields tell you why and where to look next.

| Field | Appears in | What it tells you |
|---|---|---|
| `error.details.error_code` | A 400 error on a message read | What refused the read |
| `details.content` | A message read response | `null` when Anthropic can't return the text |
| `details.model` | A message read response | Can also be `null` in that case |
| `details.content_unavailable_reason.type` | A response with no content | Why the text is missing |
| `transcripts[].object_key` | The Safety Case file | The location of a Transcript in the Case bucket |

Three values of `error.details.error_code` point at storage and keys that you control. With `cmek_key_disabled`, the refusal came from your customer-managed key. With `storage_bucket_unreadable`, it came from your bucket. The third, `customer_storage_refusal_unattributed`, covers both possibilities: one of the two refused, Anthropic has no way to say which, and you need to inspect the key and the bucket. After you repair the cause, send the read again. An error that survives the repair goes to your Anthropic account team.

The reason field has two values. `not_captured` says that a copy was never stored, while `stored_copy_unavailable` says that Anthropic can't return the stored copy. For a response with no content, investigate the message through the logs where you record message IDs.

The last field matters for workspaces that have a Case bucket. If a message stays unreadable through the API, use `transcripts[].object_key` to find its Transcript in that bucket, and turn to your own logs when no Transcript exists.